The SAP HANA CLI plugin, which brings SAP HANA database tools into Claude Code, has a capability category called data tools. It covers import and export in three formats: CSV, Excel and JSON. The same category includes data quality profiling and validation. Two example requests in the plugin's marketplace listing match it: "Export the PRODUCTS table to CSV" and "Profile data quality for the ORDERS table".